Searching for the word "parse" in a moving company's inventory estimator returns hundreds of lines: URL handling, data validation, and a few structured requests to Claude. The developer upgrading the `anthropic` Python SDK from 0.x to 1.x needs a rule for which ones matter.

The rule is narrow. A `.parse(` call is a signal when it passes `stream=`, which points to the pattern `messages.parse(stream=...)`. Those are the SDK call sites that go on the upgrade checklist.

```bash
rg -n -F ".parse(" src/
```

The `-F` flag treats the dot and parenthesis as literal text. From the results, the developer keeps the calls on the Anthropic client that include `stream=`. Other methods and modules with similar names, such as a pydantic `.parse_obj` or `urllib.parse`, are unrelated to the upgrade and stay as written.